Lena runs a university media office and wants a weekly report of the department's Zoom video channels: what each one holds and who has permission on it. She has no plan to edit anything. According to the classic OAuth scopes reference in the Zoom plugin for Claude (in Anthropic's knowledge-work-plugins repository), the permission that fits is `video_mgmt_channels:read`, or its admin form `video_mgmt_channels:read:admin`. Both are described as "View video channels information". An OAuth scope is a named permission an app requests, and each of these two is associated with the same five APIs: List channels, Get channel details, List channel permissions, List channel videos and List channel playlists. Her report script can list the channels first, then pull details, permissions, videos and playlists for each one.